When writing a validator for conversation histories bound for the Claude Messages API, check the first entry and reject any role other than `user`. Let repeated roles through, because back-to-back messages from one role are merged into one turn. Accept a mid-conversation `role: "system"` entry only if the target model is one that supports it. Those three checks mirror the rules that govern roles in the `messages` list.